**Whom to contact before replacing a customer's refresh token**

Reach a person with the Admin or Billing role in the customer's Claude organization, and settle the time with them before you touch the connection. The reason lies in how Linked billing (Claude Platform OAuth, beta) relinks a connection that has a refresh token: you unlink, the customer approves, and you exchange the new code. Until that exchange succeeds, billing through the connection stays off. Unlinking unannounced would begin this billing gap without anyone lined up to approve.